User profile scope on Claude Platform is the organization. A user profile represents one end customer, never a workspace, so there's no reason to create one for a workspace, and its `uprof_` ID works on requests through any workspace in the organization. One case breaks this pattern: a workspace that has a different user profile attached. That attachment is fixed from your side, as you can neither replace it nor remove it.